**Q: Where does the 3-statement-model skill look up a 10-K? And a quarterly filing?**

It uses SEC EDGAR. The SEC filings reference in the 3-statement-model skill (model-builder plugin, Anthropic's anthropics/financial-services repository) gives this URL pattern, with `[TICKER]` as the placeholder to fill in:

```
https://www.sec.gov/cgi-bin/browse-edgar?action=getcompany&CIK=[TICKER]&type=10-K
```

For quarterly data, swap the last parameter to `type=10-Q`:

```
https://www.sec.gov/cgi-bin/browse-edgar?action=getcompany&CIK=[TICKER]&type=10-Q
```

Locating the filing is the first step of the reference's extraction process. It comes into play only when a model template specifically requires data pulled from 10-K or 10-Q filings, and the next step is identifying the filing's reporting currency.